**Why does my agent ignore the tools I gave it?**

*I've built a few agents on the Claude API. This one has the right tools in the request but keeps skipping them or grabbing the wrong one. I always treated `description` as a comment for humans, so mine are two or three words. Does that matter?*

It matters a great deal. The `description` field of a tool definition is what Claude reads to decide whether to call that tool. Vague descriptions are the number one reason agents misfire or fail to use the tools available to them, so check yours first. Be specific about what each function does. A description such as "Look up a specific building code section by its identifier. Returns the full text of that code section." states the action, the input and the output.